In a grocery cooperative's admin panel, dragging a person into "Buyers" works, yet dragging the same person into "Store Managers" fails with a 400 every time. Both look like ordinary teams in the co-op's Claude organization.

The difference is each group's `source_type`. Claude Enterprise groups created directly, in claude.ai organization settings or through the Admin API, have `source_type: "direct"` and support every group endpoint. Groups provisioned by an identity provider, the system that manages company logins, have `source_type: "scim"`. The API can read those but not modify them. Renaming a SCIM group, deleting it or changing its membership returns 400, because the identity provider owns the group.

"Store Managers" is a SCIM group. The panel can read `source_type` from `GET /v1/organizations/rbac_groups` and disable its edit controls for `scim` groups.